Lena, a product manager, owes her director a spreadsheet on how the team's plugin performed in the Claude directory last quarter. She had planned to copy numbers off the screen by hand, and she's puzzled that this morning's installs aren't showing yet.

The **Usage** tab on the published plugin's page in the developer portal (claude.ai/directory/manage) handles the spreadsheet: she chooses a period of up to 90 days and exports the figures as CSV.

The missing installs come down to timing. Figures are computed once a day in UTC, and the tab shows the date the data runs through, which is the date to quote in her report. Before exporting she should also confirm the tab isn't marked **Preview**. That label appears until usage is recorded for a plugin, and it means the numbers on screen are samples.